**Q: I set up a Claude Security Project for our payments service. How do I let three teammates in without giving all of them the same power?**

Open the Project and click Share. From there you give each specific member one of three roles: Full, Triage, or View. Full covers managing findings, settings, and access. Triage covers viewing findings, updating their status, and starting fixes. View is for people who only need to stay informed. With three teammates, your tech lead could get Full, the engineer who works through the vulnerabilities could get Triage, and a manager could get View. A Project is the unit of access control and billing in Claude Security, the vulnerability scanning capability in Claude.ai. The feature is in beta for Claude Enterprise accounts.